**On Linux, the microphone isn't accessible to the voice assistant from the ElevenLabs cookbook in anthropics/claude-cookbooks. Someone told me it's about group membership. Is that right?**

Yes, that is what the ElevenLabs <> Claude cookbook says to check on Linux. Your user should be in the `audio` group, and this command adds it:

```bash
sudo usermod -a -G audio $USER
```

After running it, log out and back in, which the cookbook includes as part of the fix. The advice applies when the microphone is not accessible and also when the assistant raises `OSError: [Errno -9999] Unanticipated host error`.